When Claude needs to sign in during a browser task, the credential can reach the page without passing in front of Claude: 1Password injects it over a secure channel that 1Password manages. The user keeps control of the credentials, which 1Password keeps encrypted. That is the delivery method of 1Password for Claude, offered in beta on paid plans through Claude Desktop on macOS together with Claude in Chrome.